Flags that an analytics platform raises on a household's holdings are passed to the advisor as returned, holding by holding, each with a † and the note "flagged by [platform]; not a recommendation". They sit on a Fund health line, which disappears if the analytics pass was not run or produced no flags. Above that line is a table giving each asset class, its value and its share of the household, summing to 100%. The table and the line make up Current Allocation in the portfolio-rebalance-review drift-analysis template of Claude for Financial Advisors, an Anthropic plugin.